**Worked example: matching a company's needs to Powered by Claude listings**

Suppose an operations lead collects requests from several departments and checks them against Powered by Claude, the claude.com directory of businesses that use Claude. The matches rest on what each listing says.

*The finance team wants to see Claude spending beside its other bills.* Finout, a FinOps company that turns shared spend into ownership, allocation, unit economics and planning, fits this request. Through its Claude integration, cost and usage data arrive automatically via Claude's Admin API. The team gets visibility across models, tokens, service tiers and workspaces, in one unified view with other cloud and SaaS spend.

*The sales team has three requests.* For post-call activities, scoring of conversations and opportunities, and CRM updates, the match is Attention, an AI sales agent platform. For AI-powered data enrichment and automated workflows, it is Clay, a GTM (go-to-market) development environment. For a meeting assistant, CRM and knowledge base in one product, it is Day.ai, an AI-native CRM.

*The data team works with large datasets.* Databricks provides a unified analytics platform for big data and machine learning.

*Several departments want routine workflows automated.* Dust builds AI assistants for work that automate workflows across business functions.

*Office staff produce slides, spreadsheets and documents.* Genspark is an all-in-one AI workspace that includes AI Slides, AI Sheets and AI Docs. It states that its vision is the 3-day workweek.